# Troubleshooting: a Claude Managed Agents session has stopped making progress

A session is a single run of a hosted agent in Claude Managed Agents. When one goes quiet, read back through its event stream and check these three causes.

**1. A tool call is waiting for approval.**
Look for a tool-use event whose `evaluated_permission` is `ask`. Such a call is paused until the client replies with a `user.tool_confirmation` event. It waits indefinitely, so giving it more time changes nothing. If the session has no async tools, the paused call also blocks new messages, which explains why a follow-up `user.message` gets nowhere. Fix: send the confirmation now, and change the client so that it answers every `ask` event as that event arrives.

**2. A custom tool call was ignored.**
Calls to custom tools reach the client as `agent.custom_tool_use` events. Your runtime code is responsible for each of them. If the event loop has no branch for this event type, add one, and confirm that it runs for every such event in the session.

**3. The budget ran out.**
Check the most recent `session.status_idle` event. A `stop_reason` of `budget_reached` means the session has halted on its budget. The client's loop should break here, but the session is not finished for good, because this stop reason is not terminal. Only two actions resume it: changing the budget or removing it. Sending more messages or confirmations will not restart the work.